PowerPoint will offer to repair a deck if an animated shape was removed from a template slide while the slide's `<p:timing>` element stayed behind. Deleting that element as well avoids the prompt, though the slide's animations are lost along with it. A clean validation result also gives no guarantee, since some repair triggers, like a chart element repeated beyond its limit, get through `scripts/office/validate.py`. Both cautions come from the `pptx` skill in Anthropic's anthropics/skills GitHub repository.